The Message Batches API affects both price and output length for Claude Sonnet 5.5. On price, input and output tokens are each billed at a 50% discount. On length, the ceiling can go from 128K tokens, the synchronous Messages API limit, up to 300K tokens. The higher ceiling is in beta and applies only when the `output-300k-2026-03-24` beta header is sent.